After deciding to put Claude Opus 5.6 behind its route-scheduling assistant, a freight logistics company assigned one engineer to the switch. Her first plan was to swap the model name in the code, run the test suite, and patch whatever broke.

Anthropic publishes a page for this job: the Claude Opus 5.6 migration guide, at https://platform.claude.com/docs/en/models/opus-5-6/migration-guide. It covers what to change in your code when an application moves to Claude Opus 5.6, so she can work from documented changes instead of discovering them through failures.

Her prompts are a separate matter. Anthropic's Prompting Claude Opus 5.6 guide advises keeping prompts that already run on Claude Opus 5.5 and changing them only where a behavior it describes shows up. If her prompts were written for an earlier model, she should read Prompting Claude Opus 5.5 first.